**Beautiful.ai MCP: an overview**

Beautiful.ai MCP is the Beautiful.ai connector for the Beautiful.ai plugin. It appears in the Claude marketplace under the tagline "Build and edit presentations", and its job is to build and edit presentations together with the user, inside the chat.

The starting point is a description. According to the marketplace listing, a user says what they need and receives a designed deck, meaning a set of presentation slides. That deck arrives in the user's workspace and is built on the user's Brand Kit.

Work does not have to stop at the first version. The connector can continue with the deck it has just produced, and it can also take up any deck the user already has. The edits it offers are rewriting slides, adding slides, redesigning slides and restructuring the deck. Images can be added as well, drawn from three places: stock photos, web search or the user's Team Assets.

The listing also describes a visual check. In its words, the connector "checks how each slide renders and fixes what looks wrong." To render a slide is to display it in its finished visual form, so the check concerns how the slide appears.

A presentation can then leave the chat in several ways. It can be exported as a PDF or as a PowerPoint file, it can be shared, or it can be opened in the editor.